**Q: This one puzzled me for a while. I allowed a host in the Claude Code sandbox, yet my Node script's `fetch` call still couldn't reach it. Then Claude reran the command with some proxy variable in front. What was that about?**

That variable was most likely `NODE_USE_ENV_PROXY=1`. Claude Code 2.1.352 (December 17, 2026) improved how Node's `fetch` and `https` are handled in the sandbox on macOS and Linux. When they can't reach a host that is allowed, Claude is told to retry with this variable set:

```
NODE_USE_ENV_PROXY=1
```

In the same release, sandbox auto-allow, which approves sandboxed commands automatically, began accepting `NODE_USE_ENV_PROXY=1`. The improvement was stated for the macOS and Linux sandbox.